A Claude Enterprise caller that writes a Plugin's installation setting can do so without a beta header, provided that the request includes `anthropic-version`, for example `anthropic-version: 2026-10-21`. Sending the beta header is also allowed, and its exact form is `anthropic-beta: ce-plugins-2026-09-01`. This header rule applies to Set Plugin Installation Setting, the Claude Plugins API operation that sets a value for the organization or one RBAC Group.